**How to prepare your servers for Claude Managed Agents workload authorization grants**

A workload authorization grant is a short-lived JWT that Anthropic exchanges at your token endpoint so that an agent in Claude Managed Agents can get an access token for your MCP server. The feature is in beta and offered by request. Prepare both servers before onboarding any customer.

**1. Check the MCP server.** It has to implement MCP authorization and use the streamable HTTP transport. Its URL must be public, use `https`, and sit on the default port.

**2. Check the OAuth authorization server.** It has to accept JWT bearer token requests as defined in RFC 7523, and it has to accept them without client authentication. You also need a way to inspect the JWT's header and its claims, because verification reads both.

**3. Update the authorization server metadata.** Add the JWT bearer grant type to `grant_types_supported`. You may also advertise support for these grants through `authorization_grant_profiles_supported`, which is optional. This excerpt shows only the values to add:

```json
{
  "grant_types_supported": [
    "urn:ietf:params:oauth:grant-type:jwt-bearer"
  ],
  "authorization_grant_profiles_supported": [
    "urn:ietf:params:oauth:grant-profile:wag"
  ]
}
```

Keep any grant types you already list and append the new one.

**4. Review the order of authorization servers.** Anthropic finds your token endpoint by reading the metadata that MCP authorization defines. When the protected resource metadata names more than one authorization server, Anthropic picks the first entry. Put the server that handles workload authorization grants at the top of that list.